**`Agent(agent_type)` syntax in Claude Code**

`Agent(agent_type)` is an entry for an agent file's `tools` field that limits which subagent types the agent can spawn with the Agent tool. It takes effect only when the agent runs as the main thread, launched with `claude --agent`. This `coordinator` can spawn `worker` and `researcher`:

```yaml
---
name: coordinator
description: Coordinates work across specialized agents
tools: Agent(worker, researcher), Read, Bash
---
```

If the same agent runs as a subagent, Claude Code ignores the list, and the agent may spawn subagents up to the depth limit.